**Design note: keeping a Claude-extended financial model maintainable**

*Aim.* A spreadsheet that Claude has extended should remain understandable to its next owner and usable after forecasts turn into results. Four practices support that.

*Match what exists.* Asked to extend an inherited model, Claude continues the original author's patterns and conventions and comments the formulas it adds, so the workbook stays coherent. Claude Academy's example shows the scale of this: Claude added Q1 2026 through Q3 2026 on all tabs of a SaaS revenue model while retaining its 348 original formulas and cross-sheet references, its Legend tab, its earlier cell comments and its color coding. That scheme used blue for hardcoded inputs, black for same-sheet formulas, green for formulas pulling from other tabs, and yellow highlight for key assumptions to review each quarter.

*Put explanations in the cells.* Have Claude write comments on complex formulas inside the spreadsheet. External documents get separated from the file and go missing; comments go wherever the file goes.

*Record the changes.* After any extension or modification, request a changelog from Claude covering additions, extended formulas and assumptions that are new. The next handoff is cleaner for it, and the person who made the changes has a record to point to if questions come up.

*Reconcile when a quarter closes.* Give Claude the actual results, ask it to replace the projections, and have it attribute the difference from forecast to its drivers. For a revenue miss such as $8.2M against $8.5M, the drivers to separate are customer count, average revenue per user (ARPU) and churn.